Ingrid, a former math teacher now learning to build Zoom Apps, expects larger vertical numbers to push an element upward, as on a graph. In the Zoom Apps SDK Layers API they push it down. The Layers API reference in the partner-built Zoom plugin of Anthropic's knowledge-work-plugins repository puts the origin (0, 0) at the top-left corner, with X increasing rightward and Y increasing downward.

Units are `PixelValue`, which comes in three formats: `"Npx"` such as `"100px"` for CSS reference pixels, `"N%"` such as `"50%"` for a percentage of the container or view, and a raw number such as `1280` for raw physical pixels. This call therefore places a participant 40 across from the left edge and 100 down from the top:

```javascript
await zoomSdk.drawParticipant({
  participantUUID: 'uuid-from-getMeetingParticipants',
  x: 40, y: 100,
  width: 580, height: 500,
  zIndex: 1,
  cutout: 'person'
});
```